**Q: How does the nextflow-development skill check my machine, and what happens if something fails?**

Step 1 of the `nextflow-development` skill in Anthropic's Bio-Research plugin is an environment check, marked "Run first" because the nf-core pipeline will fail without a passing environment. The command is:

```bash
python scripts/check_environment.py
```

Every critical check has to pass. When one fails, the skill directs Claude to provide fix instructions, and it supplies fixes for Docker, Nextflow and Java problems. It also states a firm rule: "Do not proceed until all checks pass." Anyone working on HPC (high-performance computing) systems or with Singularity is pointed to the skill's `references/troubleshooting.md` file.